**Briefing: when the cardputer-buddy skill applies**

*What it is.* The cardputer-buddy skill belongs to cwc-makers, a plugin in Anthropic's claude-plugins-official GitHub repository for the Code-with-Claude Makers Cardputer kit. Its subject is the Cardputer-Adv's MicroPython app bundle: Claude Buddy, Snake and Hello.

*Precondition.* The device must already have been provisioned through the companion skill, m5-onboard, which handles detecting, flashing and installing. The cardputer-buddy skill covers the iteration that comes after.

*Intended uses.* The skill's description names four. A user may want to add a new app, push a single changed `.py` file without re-flashing, watch the device's serial logs, or run a one-shot REPL command.

*Triggers.* The listed phrases are "add an app", "push to the cardputer", "tail the device" and "run on the device". Follow-up work after `/maker-setup`, the plugin's slash command that clones the repository and runs onboarding, also counts.

*What is on the device by then.* In `/flash/`, the file `main.py` serves as the launcher menu and replaces the boot flow of UIFlow, the firmware installed at onboarding. Shared libraries named `buddy_*.py` cover BLE, UI, state, protocol and chars. Sprite frames are stored in `burst_frames.py`.

*Where a new app starts.* The skill advises cribbing from `buddy/device/apps/hello_cardputer.py` in the local `build-with-claude` clone. It describes that file as the smallest example of keyboard polling, font and exit conventions. A request for a magic 8-ball or a pixel pet, two ideas that the plugin's README suggests, would be modelled on it.